**Starting a Google Cloud bucket connection for EFS workspaces**

To have workspaces keep their Enterprise Frontier Safeguards (beta) data in your own Google Cloud bucket, first check that the Claude Console shows the Anthropic organization those workspaces belong to. Go to Data retention, choose **Organization** at the top, and click **Connect storage**; Claude Platform users then pick **Google Cloud Storage**. Sometimes the path is blocked: there is no usable **Connect storage** button, or the Google option is labeled **Not available yet**. In either case, your Anthropic account team is the contact.